**Quality checklist of the Decision & Notification subskill**

Subskill 2 (Decision & Notification) of the Prior Authorization Review skill, in Anthropic's anthropics/healthcare GitHub repository, has seven quality checks to pass before it completes:

- The final decision is determined.
- An authorization number is generated, if the request is approved.
- Denial reasons are documented, if it is denied.
- Documentation requests are specific, if it is pended, meaning held while more documents are requested.
- The provider letter is generated.
- The decision file is created.
- All files are written successfully.